A language tutoring app shows Claude's answer as it is written and saves the complete reply afterward. Its developer has been gluing fragments together by hand to rebuild the finished response.

The streaming helper `client.messages.stream(...)` in the Anthropic Python SDK does that work. It is a context manager that provides accumulation, SDK-specific events, the accumulated text and the final message:

```python
import asyncio
from anthropic import AsyncAnthropic

client = AsyncAnthropic()


async def main() -> None:
    async with client.messages.stream(
        max_tokens=1024,
        messages=[{"role": "user", "content": "Explain ser and estar"}],
        model="claude-opus-5-6",
    ) as stream:
        async for text in stream.text_stream:
            print(text, end="", flush=True)

        message = await stream.get_final_message()
        print(message.to_json())


asyncio.run(main())
```

`stream.text_stream` yields text for the live display. `get_final_message()` then returns the assembled message, and `to_json()` gives JSON that the app can store.